A senior analyst reviewing a colleague's note sees new forecasts but cannot tell what the earlier numbers were or why they moved. Step 9 of the earnings-analysis skill's workflow (earnings-reviewer plugin, Anthropic's financial-services repository) updates the financial model and shows the changes clearly. Estimates are updated for the remaining quarters of the current year, for next year, and potentially for the year after. The template table, with placeholder values, begins like this:

```
                        Old Est     New Est     Change      Reason
FY2024E Revenue         $XX.XB      $XX.XB      +X.X%      [Brief reason]
FY2024E EBITDA          $X.XB       $X.XB       +X.X%      [Brief reason]
FY2024E EPS             $X.XX       $X.XX       +X.X%      [Brief reason]
```

The same three rows repeat for FY2025E. Each fiscal year thus lists revenue, EBITDA and EPS (earnings per share) with the old estimate, the new estimate, the percent change and a brief reason, which answers both of the reviewer's questions.